Every Sunday, a community garden network turns its members' plot logs into short planting tips, and the newsletter doesn't go out until Wednesday. The developer calls Claude's Messages API once per log, waits for each reply, and pays standard prices for answers that nobody reads for three days.

The Message Batches API on Claude Platform suits this job. It takes ordinary Messages API requests at `POST /v1/messages/batches` and processes them asynchronously, which means that the code submits the work and collects the replies later. Batched requests are billed at 50% of standard prices, and that reduction covers all token usage.

The trade is waiting time: most batches finish within 1 hour, and the maximum is 24 hours. In TypeScript, the developer replaces the one-at-a-time loop with a single call to `client.messages.batches.create` from `@anthropic-ai/sdk`, passing the logs as a list of requests.